**Why searching may not always be available in a Claude chat**

Connectivity can affect whether Claude is able to search the internet at a given moment. A user may be on a supported model such as Opus 5.5 or Haiku 4.5, with the feature switched on, and still find that availability varies for this reason. It is a known limitation of web search, the tool in the Claude apps that informs responses with content from the live web.